SOC 2 is among the compliance credentials that Anthropic maintains for its commercial products, such as Claude for Work and the Anthropic API. Anthropic holds it in two forms, Type I and Type II, and lists the credential as "SOC 2 Type I & Type II". The same commercial list includes ISO 27001:2022, ISO/IEC 42001:2023 and a HIPAA-ready configuration with a BAA available.